**The two egress modes of `cma-sandboxes` side by side**

`cma-sandboxes`, the Helm chart for Claude Managed Agents (beta) sandboxes on Kubernetes, has two egress modes.

| Mode | Allows | Blocked ranges |
| --- | --- | --- |
| Default | Public IPv4 internet | Private ranges, the cloud metadata server, `egress.clusterCIDRs` |
| `fqdnGke` (GKE with Dataplane V2) | Port 443 on listed hosts | No list |

With `fqdnGke`, any address that a listed host's name resolves to is allowed. Only hosts whose DNS you trust belong on the list.